**I've run Amazon campaigns for years, and I'm wary of letting a tool touch them. My understanding is that the Amazon Ads by Markifact plugin for Claude can change bids and budgets but asks me first. Do I have that right?**

You do, going by the plugin's listing in the Claude marketplace, which says, "Every change waits for your approval." The listing credits the work to Markifact's Amazon Ads MCP. It names three campaign types that the MCP builds: Sponsored Products, Sponsored Brands and Sponsored Display. It also names four things that the MCP manages: budgets, bids, keywords and targets. Because the approval statement says "every change," a new Sponsored Display campaign, a raised budget and an edited keyword would each be held until you approve.